Yusuf handles releases for a small audio software company. He has uploaded a prebuilt Model Context Protocol (MCP) server to a GitLab release and written most of its description file, but the template he is following has a long string of hexadecimal characters that he doesn't know how to produce.

That string is the value of `fileSha256`. For an MCPB package, meaning a prebuilt artifact hosted on GitHub or GitLab releases, the MCP Registry (currently in preview) requires the package metadata in `server.json` to include `fileSha256` with the SHA-256 hash of the artifact. The `openssl` command computes it:

```bash
openssl dgst -sha256 image-processor.mcpb
```

Yusuf runs the command against his own `.mcpb` file and puts the resulting hash next to `"registryType": "mcpb"` and `identifier` in the package entry. Accuracy matters, because MCP clients validate this hash before installation.